No change goes through until the user approves it, Markifact says of its Microsoft Ads tooling for Claude. Within that rule, the developer describes importing from Google Ads, creating Performance Max and Search campaigns, producing audits and reports, and handling keywords, negatives, bids and budgets. These capabilities are what Markifact claims for the Microsoft Ads (Bing Ads) MCP that comes in the Claude marketplace plugin called Microsoft Ads by Markifact.